**Q: My host gives the model a `read_resource` tool that works across all connected MCP servers. A skill from one server asked it to fetch a file from another. Allowed?**

Not silently. SEP-2640, the MCP Skills Extension (created 2026-04-23, Final), calls a model-callable resource-read tool like `read_resource` a cross-server confused-deputy vector when untrusted skill content drives it. Hosts MUST bind those reads to the server the skill came from, so a skill served by server A MUST NOT trigger a `resources/read` against server B. A cross-origin read is possible only behind explicit user approval for each call, and that approval must name both servers. Hosts MUST identify the servers by a label the host assigns, not by the `serverInfo.name` a server reports about itself.